To cut cost on Claude Sonnet 5 while getting results comparable to Claude Sonnet 4.6 at high effort, choose `medium`. Fast turnaround for chat, non-coding or high-volume traffic points to `low`. The toughest coding and agentic jobs call for `xhigh`, and top capability with unconstrained tokens calls for `max`. Complex reasoning, coding and agent work in general is served by `high`, which both Claude Code and the Claude API apply by default. These values belong to the effort parameter, `output_config.effort` in the Messages API, which governs token spending.